**I set `ttl: "1h"` on the top-level `cache_control` in my Claude API request. My system prompt marker inherits that, right?**

It doesn't. The explicit marker on your system prefix and the top-level field, which enables automatic caching, each default to a 5-minute TTL (cache lifetime). Changing only the top-level one puts a 1-hour automatic entry after a 5-minute marker, and that breaks the rule that longer TTLs come first. Set it in both places:

```json
{
  "cache_control": {"type": "ephemeral", "ttl": "1h"},
  "system": [
    {"type": "text", "text": "<static system prompt>", "cache_control": {"type": "ephemeral", "ttl": "1h"}}
  ],
  "messages": [...]
}
```

The opposite mix is allowed: a 1-hour system marker followed by a 5-minute automatic tail keeps the longer entry in front.